A Project in Claude maintains context across conversations, which makes it the feature to use when converting multiple chapters of course materials. Within a Project, Claude remembers the instructor's visual preferences, theorem numbering scheme, color choices and formatting standards. Chapters converted from handwritten notes to LaTeX in separate conversations therefore stay consistent with one another.